An Enterprise plan member whose seat is Standard or Usage-Based Chat, and who has Cowork as well, could message Claude directly once the September 29, 2026 release (Claude Code 2.1.285) shipped, even without a seat that includes Claude Code. Having Cowork is part of the condition. The feature that gained this wider access is direct messages in Claude Tag.